# How to Validate Input in a Claude Code Plugin Command

These steps follow `commands/build-env.md`, the "Validated Input Command" example in the command-development skill of the plugin-dev plugin (anthropics/claude-plugins-official). In the code, `$1` is the command's first argument, an exclamation mark before a backticked command runs bash, `@` references a file, and `${CLAUDE_PLUGIN_ROOT}` gives a portable path to plugin files.

**1. Write the frontmatter.**

```markdown
---
description: Build for specific environment with validation
argument-hint: [environment]
allowed-tools: Bash(*)
---
```

**2. Check the argument.** The pattern accepts only `dev`, `staging` or `prod`.

```markdown
Validate environment argument: !`echo "$1" | grep -E "^(dev|staging|prod)$" && echo "VALID" || echo "INVALID"`
```

**3. Confirm that the plugin's resources exist.** One `test` covers the build script and another covers the configuration file.

```markdown
Check build script exists: !`test -x ${CLAUDE_PLUGIN_ROOT}/scripts/build.sh && echo "EXISTS" || echo "MISSING"`

Verify configuration available: !`test -f ${CLAUDE_PLUGIN_ROOT}/config/$1.json && echo "FOUND" || echo "NOT_FOUND"`
```

**4. Describe the success path.** Under the line "If all validations pass:", load the configuration, run the build and its validator, and ask Claude to report the build status and any issues.

```markdown
**Configuration:** @${CLAUDE_PLUGIN_ROOT}/config/$1.json

**Execute build:** !`bash ${CLAUDE_PLUGIN_ROOT}/scripts/build.sh $1 2>&1`

**Validation results:** !`bash ${CLAUDE_PLUGIN_ROOT}/scripts/validate-build.sh $1 2>&1`
```

**5. Describe the failure path.** Under "If validations fail:", instruct Claude to say which validation failed, give the expected values or locations, suggest corrective actions and document troubleshooting steps. The example lists helpful error messages and graceful failure handling among its key features.